**Options tools in the CoinDesk Data & Indices Connector**

The CoinDesk Data & Indices Connector for Claude, a digital asset market data connector, includes six tools for options, all sharing the prefix `fetch_options_`. The options group matches the spot group in size, at six tools each. Unlike the spot and futures groups, it has no tool whose name ends in `trades`. The Claude marketplace listing names them as follows:

```
fetch_options_instruments
fetch_options_tick
fetch_options_ohlcv
fetch_options_oi_tick
fetch_options_oi_ohlcv
fetch_options_orderbook
```